**Q: I'm writing a converter from Markdown to Notion and was hoping most of the ordinary text blocks look alike inside. Am I right that bullets, quotes and paragraphs share one payload?**

They do. In the Notion API reference from the notion-api skill of Anthropic's claude-tag-plugins repository, `paragraph`, `bulleted_list_item`, `numbered_list_item`, `toggle` and `quote` all use `{rich_text, color, children?}`, where `rich_text` is an array of rich-text objects and `children` is optional. Nesting list items produces sub-items, and a toggle's children are hidden or shown.

Two related blocks each add one field. A `to_do` block adds `checked`, giving `{rich_text, checked, color, children?}`. A `callout` block adds `icon`, giving `{rich_text, icon, color, children?}`, and that icon is either `{emoji}` or `{external:{url}}`.